A sports-media company builds on Google Cloud and has decided to use Claude Models on Google Cloud (Anthropic managed) to turn match statistics into short recaps. Its developer has a working prototype against the Claude API and needs to know what changes on this platform.

The SDK client is the first change. Claude Models on Google Cloud (Anthropic managed) is accessed with `AnthropicGoogleCloud`, so the recap service should construct that client. Its documentation on platform.claude.com shows the client per language, together with its credentials and settings.

Feature coverage is the second point: some features are unsupported on the Anthropic-managed Google Cloud offering. The developer should write down every Claude feature that the prototype relies on and compare that list with the documented unsupported features before porting the code to `AnthropicGoogleCloud`.